**Q: I tweaked the system prompt for my Sentry triage agent. I believe re-running `setup.sh` pushes the change to the schedule and keeps my existing Sentry credential. True?**

True. In the Sentry triage quickstart for Claude Managed Agents, the system prompt is the prose of `agents/sentry-triage.md`. After editing it, run the setup script again:

```bash
./agents/setup.sh --org <org-slug> --project <project-slug>
```

A re-run does three things. It reuses the Sentry credential already in the vault, it publishes any file edits as a new agent version, and it re-pins the deployment to that new version. The browser authorization opens again only if the vault has no active credential, for example after you archive it.